**Q: I assumed Claude Code's auto mode never pushes to the default branch. Is that right?**

No. The auto mode classifier, the model that reviews actions for you, permits pushes to any branch of the repository you're working in by default, and that includes the default branch. One case falls outside the allowance: a non-default branch whose name signals a deploy or publication target, like `production` or `gh-pages`. The classifier judges a push to such a branch on its own terms.

Three checks still apply. What the push contains is tested against the classifier's other rules. Your `permissions.deny` rules can block push commands, matched as written, in every permission mode. Branch protection on the remote also remains in effect.